A Claude Code session that runs on an organization service key isn't subject to the model blocks that a Claude Enterprise admin configured in the claude.ai admin console. The reason is that an organization-scoped credential has no user attached to it. A member who signs in, or who brings a personal API key, is covered. This link to a user defines the reach of organization model restrictions, available in Claude Code v2.1.187 and later.